Switching a participant to a different video quality in a Zoom Video SDK for Web app, for example when the number of participants with video on changes, is a two-step operation. The existing video is released first and then attached again at the new level. The Zoom plugin for Claude's video-rendering guide prescribes this order: call `detachVideo()`, and only afterwards call `attachVideo()` with the new quality.

```javascript
for (const participant of participants) {
  // Re-attach with new quality
  await stream.detachVideo(participant.userId);
  const element = await stream.attachVideo(participant.userId, quality);
}
```